**Custom tools versus the MCP connector**

Custom tools and the MCP connector both link Claude to tools on Claude Platform, and they differ in what the developer has to run. A custom tool is executed by the developer's own code: Claude asks for the call, the code performs it, and the code returns the result. The MCP connector instead connects Claude to remote MCP servers so that Claude can call the tools on those servers, and the developer runs no MCP client.